**Handling what a scraped page sends back**

Ravi's agent collects supplier catalogs from the web. His pipeline opens each downloaded file automatically and posts page titles and links to a team channel.

Both habits are risky with the browser toolset of the Anthropic Python SDK. The pages the model visits steer its actions: a page can try to point the browser at internal services, pull files off the host or trigger consequential actions. Everything a page returns counts as untrusted, including titles, URLs, file names and downloaded files. Ravi must never execute these, store them as trusted or forward them unchecked.

Links deserve particular attention. URLs reach the model and the `confirm` callback (the approval function asked before every call) unredacted, with any credentials and `data:` bodies they contain. Ravi adds his own checks between the browser's output and the steps that open files or post messages.